Streaming a Claude response that involves tools brings two jobs: assembling each message and executing the tool calls it contains. A Go developer can hand both jobs to a helper in the Anthropic Go SDK called the streaming tool runner, which is in beta. Its constructor is `client.Beta.Messages.NewToolRunnerStreaming`, shown here with a `[]anthropic.BetaTool` named `tools` and a `BetaMessageNewParams` named `params`.

```go
runner := client.Beta.Messages.NewToolRunnerStreaming(
    tools,
    anthropic.BetaToolRunnerParams{BetaMessageNewParams: params, MaxIterations: 5},
)
```